**Credential kind** is the setting in Claude Desktop's in-app configuration window (**Developer > Configure Third-Party Inference…**) that selects how users authenticate. With **Inference provider** set to **Claude API**, each authentication approach has its own value:

* **Interactive sign-in** selects Claude Console sign-in.
* **Static API key** selects a static key, entered in the **Claude API key** field.
* **Helper script** selects a credential helper, entered as the helper's full path.